**Forward proxy edits after deleting the `setup` service**

An engineer who uses their own server certificate for a Claude Enterprise MCP tunnel may have removed `setup` from the Docker Compose file. If the network has a forward proxy, that leaves a single service to edit: `tunnel-client`, under the `environment` key that it already has. Where `setup` remains, it needs the same line under a newly added `environment` key. Networks without a forward proxy skip these edits altogether. The line itself sets the variable `HTTPS_PROXY`, for example `HTTPS_PROXY: http://proxy.example.corp:3128`.